Who checked a fact, and when? Who on the team is working on what? A shared memory for software teams that use several AI tools answers both questions: its facts carry the person who checked them and the time of the check, and agents can see which teammate has which work. That shared memory is KoalaFix, offered as a connector in the Claude marketplace.